**Q: I'm building a Claude Code plugin marketplace on my laptop and haven't pushed it anywhere. Can I point Claude Code at the folder? I'm on Windows some days.**

You can. `claude plugin marketplace add` takes a local path written as `./path`, `../path`, `/path`, or `~/path`. The target decides the source type: a directory gives a `directory` source, and a `.json` file gives a `file` source. Claude Code reads either one in place.

```bash
claude plugin marketplace add ./my-marketplace
```

On Windows, paths beginning with `.\`, `..\`, or `C:\` are accepted as well.